Lowercase `true` or `false` is how a boolean tool argument appears in a mirrored HTTP header sent by a Model Context Protocol (MCP) client over Streamable HTTP. Integer arguments appear in decimal form, for example `-7` or `42`, while string arguments are taken unchanged at this stage. Only these three primitive types can be annotated with `x-mcp-header` for mirroring into `Mcp-Param-{Name}` headers. The step that produces the string form runs before all other encoding checks and is called type conversion in SEP-2243 (created 2026-02-04, Final, a historical record of the accepted design).